`Thinking`, the Anthropic Go SDK request field that configures Claude's internal reasoning, accepts values that some Claude API models reject with a 400 error. `ThinkingConfigParamOfEnabled`, the token-budget helper, is rejected on Fable 5/5.1/5.2, Mythos 5/5.1/5.2, Opus 4.7+ and Sonnet 5+. `OfDisabled`, the variant that turns reasoning off, is rejected at every effort level on Claude Opus 5.6, Claude Sonnet 5.6 and Claude Opus 5.5. Claude Opus 5 rejects `OfDisabled` only when the request also uses effort `xhigh` or `max`.